Kiosks at a ferry terminal call a service that answers passengers' rebooking questions. Claude writes the answers as free text, and a fragile adapter guesses which sentence is the outcome, which is the message and which describes a problem, then packs the pieces into the reply format that the kiosks parse.

Producing Claude's answer in the format of an API response is a use case for structured outputs, a stable Claude Platform feature. The developer describes the reply as a JSON schema, for example a body with `status`, `data`, `errors` and `metadata` fields, and sends it with the request. Claude's response follows that schema, so the guessing adapter can go. In the Python SDK, the body is written as a Pydantic class and passed as `output_format` to `client.messages.parse`, with a supported model such as `claude-opus-5-6`.